A policy analyst at a trade association drafts comment letters and needs to know when comment windows on proposed federal rules close. She asks where her team's monitoring gets those dates.

According to the `reg-feed-watcher` skill in anthropics/claude-for-legal (regulatory-legal plugin), one of its free, always-active feeds is the Federal Register API:

```
https://www.federalregister.gov/api/v1/documents
```

The skill says this API covers all US federal agencies. It is queried for each watchlist regulator by agency slug (the agency's identifier in the API), date range since the last check, and document type. It returns structured data: document type, title, abstract, effective date, comment deadline and citation. The comment deadline comes back for NPRMs, which are proposed rules, so that field holds the dates she needs.